**Q: I'm the admin for our Claude Code rollout. We push `managed-settings.json` and an MDM profile to every laptop, so cloud sessions are covered too, aren't they?**

No. Managed settings are the ones an organization enforces, and the copies installed on a device, whether a `managed-settings.json` file or an MDM profile, don't reach a Claude Code cloud session. That session runs on a different machine from the laptop. What does reach cloud sessions is your organization's server-managed settings. Coverage depends on the surface, though, so confirm which cloud sessions receive server-managed settings before you count on a policy being in force in all of them. If you run a self-hosted environment, it has one more source, since it also reads the managed settings file in its runner image.